By default, Claude Platform may run a model's inference in whichever available geography gives optimal performance and availability. That behavior corresponds to the value `"global"`. The single alternative confines inference to infrastructure based in the United States and is written `"us"`. Both values belong to the `inference_geo` parameter of the Messages API, which Claude 4.6 and later models support. A workspace's default inference geo, where one has been configured, determines what a request gets when it omits the parameter.